**Planning to archive the operator service account on our OAuth app and swap in a new one. Customers have their own tokens, so refreshes shouldn't care, should they?**

They do care. In Claude Platform OAuth Linked billing, a Beta Service, changing or archiving the operator service account makes every refresh of a working customer token fail with `unauthorized_client`. Other causes of that error, such as a missing default workspace, revoke nothing and clear once you fix them and resend. This one is different, because sending the refresh again can't help. The impact is largest if you turned off operator-only authentication: only a customer's own access token can bill them then, so their requests fail as access tokens expire without refreshes.